Hana is writing an onboarding note for new testers at a travel booking firm and wants to list every packaged ability in the API testing add-on her team uses with Claude. That add-on is Swagger Contract Testing, a Claude marketplace plugin, and it includes seven skills: asyncapi-generator, asyncapi-parser, drift-testing, oas-generator, openapi-parser, pact-coverage and pactflow. She can group them by job. The two generators produce specs from a codebase when none exists, and the two parsers turn specs into test cases for Drift, the command-line tool used to check APIs against specs. The drift-testing skill verifies API implementations against OpenAPI specifications, pact-coverage finds what existing Pact consumer tests leave unexercised, and pactflow is the expert assistant for PactFlow and Pact contract testing.